**Sending a signed test event to a Zoom webhook server**

To exercise a server that verifies Zoom signatures, a test request needs two headers, `x-zm-signature` and `x-zm-request-timestamp`. The partner-built Zoom plugin's webhook example passes them with curl:

```bash
curl -X POST "$WEBHOOK_BASE_URL/webhook" \
  -H "Content-Type: application/json" \
  -H "x-zm-signature: $SIGNATURE" \
  -H "x-zm-request-timestamp: $TIMESTAMP" \
  -d '{"event":"meeting.started","payload":{"object":{"id":"123","topic":"Test Meeting"}}}'
```

`TIMESTAMP` comes from `$(date +%s)`. `SIGNATURE` is `v0=` plus the output of `echo -n "$MESSAGE" | openssl dgst -sha256 -hmac "YOUR_SECRET" -binary | xxd -p`, where `MESSAGE` follows the pattern `v0:${TIMESTAMP}:{JSON body}`. Together these commands make up the example's event handling test.